A student may wonder what a role is like day to day, how salaries really progress and how much demand exists where they want to work, or which different routes led people to an appealing position. They may also ask which roles are emerging in their field over the next 5-10 years, and which careers apply skills like those of their major differently. Researching these with Claude or another AI is the information gathering stage of Claude Academy's "AI in career planning" exercise, in the AI Fluency for Students course.